Claude Opus 5.5, Claude Sonnet 5.5 and Claude Haiku 4.5 are the previous models in their families on the Claude API. Their model IDs are `claude-opus-5-5`, `claude-sonnet-5-5` and `claude-haiku-4-5-20251001`. Of these three IDs, only the Haiku one ends in a date suffix. The newer models in the same families are Claude Opus 5.6, Claude Sonnet 5.6 and Claude Haiku 5.5.